Long tool results don't reach a tracing backend whole from Claude Code. If a captured value on a `tool.output` span event ends abruptly, look for its companions `<attribute>_truncated` and `<attribute>_original_length`, which Claude Code adds when it cuts an attribute at the content limit. That limit defaults to 60 KB and is applied per attribute. The originating tool is identified one level up, by `tool_name` on the `claude_code.tool` span. This belongs to Claude Code's beta OpenTelemetry traces with `OTEL_LOG_TOOL_CONTENT=1` set.